Two separate gates can stand between a click on **Open Claude Console** and the redirect to `platform.claude.com` in Claude Models on Google Cloud (Anthropic managed). One belongs to a Google Workspace or Cloud Identity administrator, who must allow the Claude Console when a Google page reports "Access blocked". The other is the IAM access check that Google Cloud performs on the click. Of the predefined roles, the only one that passes this check is `roles/claude.admin`, granted on the project.